**Q: So when the claude-for-manufacturing consolidated dataset flags actuals as `probable_standard`, they get thrown out?**

They are kept. The flag marks recorded hours that may be the standard time posted at close instead of the time the operation took. Flagged rows stay on the `operation_actuals` tab and are shown, and `confidence_reason` becomes required for them. It gives the arithmetic that set the flag: which work orders, which figures, and how far apart they are. What changes is their rank in quoting. The `quote-build` skill never places them above a geometry-derived estimate because, in the contract's words, "they may be the routing wearing a work order number."